**Q: Haven't decided between Messages API, Agent SDK and Managed Agents for Claude for commerce. Which platform keeps all three open?**

The Claude API. Claude for commerce, Anthropic's open-source shopping and merchant agent blueprint, has three paths: the Messages API, the Claude Agent SDK, and Claude Managed Agents. The Claude API is the one platform that all of them run on, so starting there lets you compare the three without switching providers.

Other choices narrow the field. Sending traffic through your own gateway is an option of the Messages API and Agent SDK runtimes, as are Amazon Bedrock, Claude Models on Google Cloud (Google managed), and Microsoft Foundry. The Claude Managed Agents path runs on the Claude API.